**In Claude Code cloud sessions, does my first message have to wait for my synced plugins' MCP servers to come up? One of them I actually need right away.**

By default it no longer waits, as of Claude Code 2.1.304. In cloud sessions, the first turn of a new conversation goes ahead without waiting for the local (stdio) MCP servers of plugins synced from claude.ai.

The exception covers your case. A server that sets the following option is still waited for before that first turn:

```
alwaysLoad: true
```

Set it on the server you need from the start, and the other synced local servers will not hold up the conversation's first turn.